A happy client told a bookkeeper, "You should talk to my friend who runs the bike shop." The bookkeeper now needs a plan for approaching the shop owner.

The outreach-composer skill in Anthropic's Small Business plugin covers this with its warm or referral sequence, which runs 3 messages over 2 weeks. Each message has a ceiling, or maximum length.

1. On day 0, she leads with the connection by name and asks directly, in no more than 150 words.
2. On day +5, she adds the specific relevance to the shop owner's situation, in no more than 70 words.
3. On day +14, she closes out and mentions that she will tell the referrer she tried, in no more than 50 words.

Before she sends the first message, the skill has her confirm that the client is happy to be named.